A hobbyist runs a photo site whose static pages, image files and small SQL database all live on Cloudflare, and he wonders whether Claude Code can be linked to that platform. The claude-automation-recommender skill, found in the Claude Code Setup plugin in anthropics/claude-plugins-official, recommends Cloudflare MCP for such projects. It is an MCP (Model Context Protocol) server, meaning a connection from Claude to an external service.

The skill's reference ties the recommendation to four Cloudflare products: Workers for edge functions, Pages for static site hosting, R2 for object storage and D1 as an edge SQL database. A site with pages on Pages, images in R2 and records in D1 uses three of the four. To get recommendations for his project, he can ask, "help me set up Claude Code".